**Reviewing a teammate's Claude Managed Agents PR: it calls `client.beta.sessions.*` through the SDK and never sets a beta header. That's a bug, right?**

No, leaving it out there is correct. Claude Managed Agents (beta) does require the `managed-agents-2026-04-01` beta header, but the SDK sets it automatically on every call in four namespaces:

- `client.beta.agents.*`
- `client.beta.environments.*`
- `client.beta.sessions.*`
- `client.beta.vaults.*`

Session calls fall in that list, so your teammate's requests already carry the header. The requirement itself applies to Managed Agents generally. A cURL request that bypasses the SDK has nothing adding the header for it and needs to include `managed-agents-2026-04-01` itself.